**Blocking a directory connector before anyone asks for it**

An administrator of a Claude Enterprise organization may want to stop requests for a connector from the connector directory even though nobody has asked for it yet. The Claude API allows this, and the same call works for a connector that members did ask for. Each call covers a single connector for the organization. The request is `POST /v1/organizations/connector_request_blocks/{directory_connector_id}`, and its name is Set Connector Request Block. It belongs to the beta Connectors API, which Claude Platform (Claude Console) organizations and organizations with HIPAA readiness enabled cannot use.